Do the tools on a tunneled MCP server work, now that members can sign in? In a Claude Enterprise MCP tunnel setup, connecting the server's connector from claude.ai and approving access verifies the OAuth sign-in. Checking the tools that the server offers, for instance a server at `https://docs.abc123.tunnel.anthropic.com/mcp`, takes one more action: test the MCP tunnel with a tool call.